**We tuned the model, effort and prompts, and our median latency looks great. Why do a few tasks still take forever?**

Those levers don't touch the far tail. On the Claude API, token management, model choice, effort and thinking settings shorten p50 and p90 latency (the median and 90th-percentile task times), but none of them bounds p99, the slowest one percent. The most extreme waits often come from erroneous trajectories: a call that stalls, a reply that runs on, or a loop that keeps looking things up. To contain them, your agent needs explicit limits on its longest tasks. You can count tokens, calls or seconds to tell when a task has gone on too long, using mechanisms such as `max_tokens`, a turn cap or a timeout.